# Questions and answers: a PowerShell hook in Claude Code can't find its script

**My Windows hook looks right, so why is the path broken?**

```json
{
  "type": "command",
  "shell": "powershell",
  "command": "& \"$CLAUDE_PROJECT_DIR\\.claude\\hooks\\check.ps1\""
}
```

The bare `$CLAUDE_PROJECT_DIR` is the cause. PowerShell resolves that spelling to `$null`, so the project root disappears from the front of the path.

**What should I write in its place?**

A PowerShell shell-form command can reference the project root as `$env:CLAUDE_PROJECT_DIR` or as `${CLAUDE_PROJECT_DIR}`:

```json
{
  "type": "command",
  "shell": "powershell",
  "command": "& \"$env:CLAUDE_PROJECT_DIR\\.claude\\hooks\\check.ps1\""
}
```

**Can single quotes save me the JSON escaping?**

No. PowerShell leaves variables unexpanded in single-quoted strings, so path placeholders such as `${CLAUDE_PROJECT_DIR}` work only in double-quoted ones.

**Which PowerShell runs the command?**

With `"shell": "powershell"` set on a command hook, Claude Code auto-detects `pwsh.exe` (PowerShell 7 and later). Its fallback is `powershell.exe`, for Windows PowerShell 5.1. The setting applies to the individual hook that carries it.

**I ran `claude --debug` and saw nothing. Where is the output?**

That flag writes to a file and doesn't print to the terminal. Hook execution details are in `~/.claude/debug/<session-id>.txt`. To pick the location yourself, start with `claude --debug-file <path>`.

**How do I check whether the hook matched at all?**

Set `CLAUDE_CODE_DEBUG_LOG_LEVEL=verbose`. The log then includes finer matching information, such as hook matcher counts and query matching.